**Quick reference: adding and removing Claude plugin marketplaces**

A marketplace is a collection of Claude plugins, each of which packages skills, connectors and sub-agents. Anthropic provides built-in marketplaces, and Knowledge Work is added by default. Further marketplaces come from Anthropic's curated list or from a Git repository.

**Starting point for both routes**

Open the Customize menu and go to the Plugins tab; on the web, the Customize page at claude.ai/customize also works. On the Plugins page, click "Add," then select "Add marketplace."

**Route 1: Browse Anthropic sources**

This option lists marketplaces curated by Anthropic, such as Knowledge Work, Life Sciences, Financial Services and Legal. Click "Add" next to the one you want, then click "Done."

**Route 2: Add from a repository**

Enter a repository URL. For GitHub, the short form `owner/repo` is accepted too.

| Host | What works |
|---|---|
| github.com | Repositories |
| gitlab.com | Public repositories |
| bitbucket.org | Public repositories |

Some organizations limit which marketplaces can be added. In that case Claude refuses any repository that the organization doesn't allow, and an Owner is the person to ask about permitted sources. Install plugins only from sources you trust, since a plugin may include local MCP servers that run on your computer with the same permissions as any other program you run.

**Removing a marketplace**

Find the marketplace in the Plugins section, click the menu button in the right corner, and select "Remove." The same procedure removes the default Knowledge Work marketplace.